**A user uploads their style guide, and my agent also downloads a stranger's README. Can I paste both into a user message?**

Only the style guide. When you decide where file content goes in a Claude API conversation, ask whether your user expects Claude to trust it. Your user wants Claude to follow their own style guide, so a user message is a suitable place for it.

The downloaded README is something the user wouldn't expect Claude to trust. Such a file, or stored memory of the same kind, must reach Claude only inside a `tool_result` block. That covers the first version as well as later updates: don't seed it in the opening message and switch to tool results afterward. System messages are reserved for files that you alone control.